**Where the tokens land**

Marek, a data engineer, watches how full his Claude Code session gets during long refactors. He wonders whether loading his pipeline reference notes costs the same room as handing off a long log analysis.

The two land in different places. A skill, which is reusable instructions or knowledge that Claude loads, adds to the main context window, the working space of his conversation. A subagent, which is an isolated worker, uses a separate context window with its own input and output tokens, and only its summary returns to the main conversation.

Marek keeps the pipeline notes as a skill, since Claude needs that content in the conversation and he accepts the space it takes. He sends the log analysis to a subagent, so the reading happens in another window. That work still uses tokens, but they belong to the subagent's window.